**Q: We've added an agent to our team and it's getting fuzzy who does what. Can I just let the agent assign everyone's responsibilities?**

Let it draft, but keep the decision with people. Claude Academy's guidance for human-agent teams is to write a roster, which is a list of every recurring job the team does, with exactly one owner for each job. Agents belong on that roster alongside the humans. The agent is useful at the first step: ask it to propose the list of recurring jobs based on what it can read. The people on the team then review that proposal and decide. Handing over the final assignment would skip the step that Claude Academy reserves for humans, and sharing a job among several owners would break the one-owner rule.